**My help desk must answer in French even when someone types in English. Where does that rule go in a `client.messages.create` call in Python?**

It goes in the `system` parameter of the Messages API call, separate from the `messages` list. With the Anthropic Python SDK and Claude Opus 5.6:

```python
client = anthropic.Anthropic()

message = client.messages.create(
    model="claude-opus-5-6",
    max_tokens=1024,
    system="Always respond in French, regardless of the language the user writes in.",
    messages=[{"role": "user", "content": "How do I reset my password?"}],
)

print(message.content)
```

The user's question here is in English, and the system prompt tells Claude to answer in French anyway. Without such an instruction Claude infers the language from the conversation. Keeping the rule in `system` holds it steady across every turn.